**`<<'YAML'` versus `<<YAML`**

`<<'YAML'` starts a heredoc (text written inline up to a closing `YAML` line) with shell expansion disabled; the quotes around the delimiter are what disable it. Use this form when passing a body to the `ant` CLI, for example to create an agent, a beta Claude API resource:

```sh
ant beta:agents create <<'YAML'
name: Research Agent
model: claude-opus-5-6
system: |
  You are a research assistant. Cite sources for every claim.
tools:
  - type: agent_toolset_20260401
    default_config: {permission_policy: {type: auto}}
    configs:   # a research agent needs the web; otherwise set both to false
      - {name: web_fetch, enabled: true}
      - {name: web_search, enabled: true}
YAML
```